**The `Plugins` service in the Anthropic Go SDK (beta)**

`client.Beta.Organization.Plugins` is the beta service in the Anthropic Go SDK (anthropic-sdk-go) for managing an organization's plugins. Five methods sit directly on it: `New`, `Get`, `Update`, `List` and `Delete`. It also carries three sub-resources, named `Versions`, `InstallationSettings` and `Shares`, each with methods of its own. Every request that the service or its sub-resources make goes to a path under /v1/organizations/plugins.

```go
client.Beta.Organization.Plugins                      // New, Get, Update, List, Delete
client.Beta.Organization.Plugins.Versions             // New, Get, List, Download
client.Beta.Organization.Plugins.InstallationSettings // Update, List, Remove
client.Beta.Organization.Plugins.Shares               // List
```